**Making sure the agent reads the memory text that was downloaded**

Say a team shares a style guide through a memory store and wants an agent in a self-hosted sandbox to read only what the worker downloaded, with no local alteration during the session. In Claude Managed Agents (beta), attaching the store with `access: "read_only"` protects the store, while the local files can still be modified by shell commands or sandbox-served tools. The fix lies in the agent's tools. Leave out every custom tool and MCP server that writes to the sandbox filesystem, and turn off `bash`.